**Q: Can I skip installing any app and just use `GITHUB_TOKEN` for the Claude Code GitHub Action on Bedrock? It seems like the least work.**

You can, with one catch: GitHub doesn't trigger your CI workflows on commits made with `GITHUB_TOKEN`. The Claude Code GitHub Action pushes commits and posts comments through a GitHub identity, and when it runs through a cloud provider (Amazon Bedrock, Google Cloud's Agent Platform, or Microsoft Foundry) you choose that identity from three options. You can install the official Claude GitHub App on the repository, create a custom GitHub App, or use GitHub's automatic `GITHUB_TOKEN`, which needs no app to create or install. To use the automatic token, set this line on the action's step:

```yaml
github_token: ${{ secrets.GITHUB_TOKEN }}
```